**Q: I'm building my first Claude Code plugin and it needs a little helper program. Do my users have to install it separately, or does Claude need its full path?**

Neither is needed on Claude Code 2.1.91 or later. That release, dated April 2, 2026, allowed plugins to ship executables under a `bin/` directory and invoke them as bare commands from the Bash tool, which is the tool Claude Code uses to run shell commands.

"Bare command" means the executable's name alone, with no path in front. If your plugin includes an executable at `bin/my-helper`, for example, the Bash tool can call it as `my-helper`. The helper travels inside the plugin itself.